**`ZoomCobrowse`**

`ZoomCobrowse` is the JavaScript constructor that initializes the Zoom Cobrowse SDK, according to the Cobrowse SDK API reference in the partner-built Zoom plugin of Anthropic's `knowledge-work-plugins` repository. It is called with `new` and takes one argument, a config object:

```javascript
const cobrowse = new ZoomCobrowse(config);
```

The resulting `cobrowse` object is the one on which the reference calls methods such as `startSession()` and registers event handlers with `on`.